**How Claude Desktop on 3P finds the `aws` executable**

By default, Claude Desktop on 3P, the app's third-party inference deployment, locates the `aws` executable on PATH. From version 1.13576.0 an administrator can specify the location instead, and the value must be an absolute path. The setting has no effect when the inference provider is Amazon Bedrock Mantle. It appears as **AWS CLI path** and is stored in the string key `inferenceBedrockAwsCliPath`.